When you are building a Claude Code plugin and, at the same time, the plugin it depends on, you can skip installing that dependency from its marketplace. Claude Code accepts a local copy as meeting your plugin's dependency entry. To get both plugins loaded from your working directories, launch Claude Code in a shell with one `--plugin-dir` flag for each:

```bash
claude --plugin-dir ./my-dependency --plugin-dir ./my-plugin
```